# One Bedrock request in four languages: TypeScript, Go, Java and C#

Anthropic's client SDKs call Claude on Amazon Bedrock's `bedrock-runtime` endpoint. Client construction differs by language, while routing works the same way in all of them: the prefix on the model ID decides it. `global` selects the global endpoint. Any other prefix selects a regional endpoint named for its geography, such as `au` for Australia or `jp` for Japan. Models differ in the endpoint types they offer, so confirm the prefix for your model. The examples below use Claude Opus 4.6 on the global endpoint.

TypeScript has a dedicated package, and the constructor takes the AWS region:

```typescript
import AnthropicBedrock from "@anthropic-ai/bedrock-sdk";

const client = new AnthropicBedrock({ awsRegion: "us-west-2" });

const message = await client.messages.create({
  model: "global.anthropic.claude-opus-4-6-v1",
  max_tokens: 256,
  messages: [{ role: "user", content: "Hello, world" }]
});
```

Go and Java both draw on the default AWS credential provider chain, and each then accepts the same model ID in its request parameters. In Go:

```go
client := anthropic.NewClient(
	bedrock.WithLoadDefaultConfig(context.Background()),
)
```

In Java:

```java
AnthropicClient client = AnthropicOkHttpClient.builder()
    .backend(BedrockBackend.fromEnv())
    .build();
```

C# uses `AnthropicBedrockClient` from the `Anthropic.Bedrock` namespace and throws when no AWS credentials are configured:

```csharp
AnthropicBedrockClient client = new(
    await AnthropicBedrockCredentialsHelper.FromEnv()
    ?? throw new InvalidOperationException("AWS credentials not configured.")
);
```

Setting `Model = "global.anthropic.claude-opus-4-6-v1"` in the `MessageCreateParams` passed to `client.Messages.Create` then gives global cross-region inference.

One warning covers all four languages. The latest SDK sends API version `2026-10-21` by default, which models numbered 4.6 or lower, including Claude Opus 4.6, don't support on Bedrock; such requests can return a 400 error. For these models, pin the SDK to the version you already run or install the last major version before `2026-10-21`.